Configuration changes at a cinema chain ship with the Thursday release train. An engineer plans to swap the secret that authenticates Anthropic's alerts on Monday, assuming the old value will keep working for a few days.

There is no overlap period. For an organization webhook endpoint (beta on the Claude API), `POST /v1/organizations/webhooks/{webhook_endpoint_id}/regenerate_signing_secret` retires the previous signing secret immediately. Every delivery after that is signed with the new secret, and this includes retries of events that happened earlier. A receiver still holding the old value couldn't verify anything from Monday to Thursday. The engineer should make the call only when the receiver can be updated right away, and should store the `signing_secret` from the response securely, since get and list responses don't include it. The request needs `anthropic-beta: webhooks-2026-10-07`.